The Sprinto plugin's listing in the Claude marketplace says it helps authorized organization users search and manage policies. Its tool list includes these policy tools:

```
action__ADD_POLICY
action__ADD_POLICY_EXCEPTION
action__APPROVE_POLICY_V2
action__ASSIGN_POLICY_ACK_TO_EMPLOYEES
```

Going by their names, two of them add something (a policy and a policy exception), one approves a policy, and one assigns a policy "ACK" to employees.